**Am I right that I set up my organization's playbook for Claude's Legal plugin in a local file?**

Correct. The Legal plugin's marketplace listing says that the playbook is configured in a local settings file. Three things are defined there: standard positions, acceptable ranges and escalation triggers. This configuration matters for contract work, because the `/review-contract` command reviews contracts clause by clause against the configured negotiation playbook. More broadly, the listing describes the plugin's contract review, NDA triage, compliance workflows, legal briefings and templated responses as all configurable to an organization's playbook and risk tolerances.